Marisol runs a small tutoring company and has hired a contractor to build a Mac app for live video lessons. The contractor's first question is where the code that talks to the video service should live, and how the windows on screen should reach it.

The partner-built Zoom plugin in Anthropic's knowledge-work-plugins GitHub repository sketches an answer on the macOS Architecture Concept page of its Video SDK skill. The app's AppKit or SwiftUI views talk to a component called the Session Coordinator. The coordinator in turn calls two things: the Zoom Video SDK for macOS and a Token API.

```text
AppKit/SwiftUI Views --> Session Coordinator
Session Coordinator --> Zoom Video SDK macOS
Session Coordinator --> Token API
```

In this layout the views have no direct link to the SDK or to the Token API. Both are reached through the coordinator.